Transcript timelines, summaries, next steps and play URLs are among the resource families available from a Zoom meeting's recording over MCP. Getting them requires a `meetingId`, given as a meeting UUID or a recording-capable identifier. A passcode can be supplied in plaintext as `raw_passcode` or encoded as `encode_passcode`, and `types`, `clip_num` and `play_time` optionally select the resource type, clip and playback position. The Zoom plugin's tool reference assigns this work, under the scope `cloud_recording:read:content`, to `get_recording_resource`.